The **Skip all approvals** permission mode of Claude Desktop on 3P (20.3155.0 or later) drops most prompts in a task but keeps them for changes outside the task and for some websites. Claude asks before it adds another folder to the task, deletes files in a folder, saves a skill, or creates, changes, runs, or deletes a scheduled task. It also asks about certain sites in the built-in browser and, in Claude in Chrome, about sites that Anthropic rates as high-risk. Before Claude Desktop 20.24353.0, Claude can ask about other sites in Claude in Chrome too.